**Decision Guide: Getting a Plant System's Data into Claude for Manufacturing**

The Claude for Manufacturing plugin, listed on the claude.com marketplace, reaches plant systems in different ways depending on what each system offers. These questions can be asked of one system at a time.

**Is it Microsoft 365, Oracle NetSuite, Infor M3 or Autodesk Fusion?**
The plugin works with these four, on the condition that they have been connected. For Fusion, the plugin includes a connection that its listing marks as sending data to another service.

**Is it some other system?**
Anything outside those four goes through the `custom-connector` skill. That skill is meant for manufacturing systems with no vendor MCP, meaning no Model Context Protocol connector supplied by the system's own vendor. It works down an access ladder of seven tiers, in order. The top four are:

1. Vendor MCP
2. Community MCP
3. A scoped API wrapper
4. A read-only database view

**Does the system have no connector at all?**
In that case the plugin runs on scheduled file exports.

**Is the data arriving by more than one route?**
The `data-consolidate` skill joins the plant's scheduled exports and its connector data into one working dataset. The records it covers include items from the ERP (enterprise resource planning) system, which may be NetSuite or Infor M3, along with sales orders, production work orders, purchase orders, inventory and routings. A plant with a connected NetSuite account and a second system that can only export files on a schedule would use `data-consolidate` to bring both into the same dataset.